Analytics-focused teams that connect AI agents to the Rootly incident management platform have an optional read-only mode intended for them. There is also a choice of tool profile, which can be either full or slim. The read-only option and the two profiles are features of the Rootly MCP server, as described in the Rootly connector's listing in the Claude marketplace.